**Declining a refund in the ticket-deflector skill**

Anthropic's Small Business plugin, published in the GitHub repository anthropics/knowledge-work-plugins, contains a skill called ticket-deflector. Among its reference files is a worked example, `deny-refund-request.md`, built around a made-up customer. The example covers a refund request that written policy does not allow, and it calls this "the harder case": the reply has to say no, offer another remedy, and still keep the customer.

In the scenario, a long-standing customer writes angrily about a stand mixer bought fourteen months earlier. The business owner forwards the email and asks for an answer.

Most of the weight falls on the policy check, which the example labels "the step that decides this reply." Two things are read before any drafting begins: the written refund policy and the relevant help-centre article. The sample policy accepts returns within 60 days, so the refund is unavailable. The sample article describes a two-year manufacturer warranty on motor and gearbox failure, with the business filing the claim for the customer. That gives her a real remedy at no cost.

Loyalty and anger do not change the result. The example tells Claude not to draft a refund because the customer is a good one and the email is heated. Her eleven prior orders are treated as grounds for careful handling, "not a reason to invent an exception the owner never wrote." An exception remains possible, but the owner decides on it after reading the draft.

The example also names three qualities of its draft reply. The refusal comes early and in plain words. The reason is given once, with no second apology for the policy. The message closes on a step the customer can actually take, which in the sample is sending a short video of the mixer's noise so the claim can be opened.